If you roll back self-hosted Claude Managed Agents and later upgrade a second time, that second upgrade writes over the configuration that the new release has today. To avoid losing it, copy the files somewhere else before the rollback, under either method. Docker Compose operators should take particular care, as their files might hold the only copy of a secret: save `.env` and `compose.config.yaml` from the new Compose directory. Kubernetes operators save the new release's values files.